**One app, very different requests**

A coding assistant might receive a one-fact lookup, then a stubborn bug report a minute later. The lookup needs hardly any reasoning, perhaps none, and the bug calls for extended work. A Claude model such as Claude Opus 5.6 can vary its amount of pre-answer reasoning in just this way, depending on what each request demands. Claude Platform calls the behavior adaptive thinking, and the Messages API requests it with `"type": "adaptive"` in the `thinking` parameter.